# How long a passed credential stays on an SSH host

A credential that Claude Desktop hands to an SSH remote session doesn't leave the host when Claude stops responding. It remains until a host restart, a replaced remote server, an expired no-connection time limit, someone ending the process, or Claude Desktop ending it for a fresh start or after certain configuration changes. Archiving, deleting or automatically deleting the session also ends it, but only while Claude Desktop is connected to the host. What holds the credential all this time is the idle Claude Code engine.